**Limits on Claude for M365 and Claude Design**

Claude for M365, the set of Excel, PowerPoint, Word, and Outlook add-ins, is subject on Claude Enterprise to the same organization, group, and per-user spend limits and the same model restrictions as other Claude surfaces. Claude Design, which is in beta, bills from the organization's consumption at standard API rates. Organization, group, and per-user limits apply to Claude Design as well.